**Deciding who gets which Claude surface, and when**

After creating its groups, an organization that is deploying Claude Enterprise faces a scheduling question. Its contract may cover several surfaces, meaning places to use Claude such as Claude chat or Claude Code, and turning all of them on together ignores whatever the rollout strategy says about each group. The alternative is to match groups to surfaces and choose the moment for each match. That work is the Access decision, number two among the five decisions of a Claude Enterprise deployment.